# Code review: response handling for programmatic tool calling

This review covers a Python client for programmatic tool calling on the Claude API (code execution tool `code_execution_20260120` or later), in which Claude's code calls the client's tools from a code execution container. Here `resp` is a Messages response parsed into a dict, and `run_tool` is the team's own helper, which returns a string.

```python
call = next(b for b in resp["content"] if b["type"] == "tool_use")
messages = [{"role": "user", "content": [
    {"type": "tool_result", "tool_use_id": call["caller"]["tool_id"],
     "content": run_tool(call)},
]}]
```

**History is discarded.** Resuming Claude's code takes the full conversation, including the assistant turn's `text`, `server_tool_use` and `tool_use` blocks with `caller`, and then the results message.

**The pause test is missing.** A response paused on programmatic calls has `stop_reason: "tool_use"` and a `tool_use` block whose `caller` names a code execution version. A direct call has `"caller": {"type": "direct"}` and no `tool_id`.

**The ID is wrong.** `caller["tool_id"]` identifies the code execution run, such as `srvtoolu_abc123`. A `tool_result` needs the call's own `id`, such as `toolu_def456`.

**Only one call is answered.** Every pending programmatic call needs its result in the same user message.

```python
if resp["stop_reason"] == "tool_use":
    pending = [b for b in resp["content"] if b["type"] == "tool_use"
               and b["caller"]["type"] == "code_execution_20260120"]
    if pending:
        messages.append({"role": "assistant", "content": resp["content"]})
        messages.append({"role": "user", "content": [
            {"type": "tool_result", "tool_use_id": b["id"], "content": run_tool(b)}
            for b in pending
        ]})
```

The continuation must also carry the paused response's container ID and should repeat the original `tools`.

**Completion needs a branch.** The `srvtoolu_abc123` ID returns in the final response, as the `tool_use_id` of a `code_execution_tool_result` block. Claude's `text` answer comes after it, with `stop_reason: "end_turn"`.